**Troubleshooting: who is paying for my Claude Code usage?**

*Usage appears on a Claude Console organization although I signed in with claude.ai.* Your claude.ai login may have ended. Claude Code can then continue on the sign-in created by `ant auth login`, and that sign-in bills your Claude Console organization. Version 2.1.319 (November 6, 2026) added a warning for this switch. It also added a startup line naming the billed Console organization in a case where the `ant auth login` sign-in is in use.

*I work behind a Claude apps gateway, have no spend limit, and see no spend figures.* Version 2.1.319 added spend for today, this week and this month to `/usage` for developers in exactly that position. The figures depend on the gateway, which must run 2.1.319 or later, so ask its operator which version is deployed.

*I belong to several groups and an unexpected pooled group budget paid.* The gateway operator controls this. Version 2.1.319 gave the gateway `admin.pooled_conflict_rule` and `admin.pooled_priority_order`, which set the pooled group budget that pays first for a developer in several groups.

*I hit the gateway's spend limit and need the reset time.* Version 2.1.321 (November 9, 2026) changed that error to show the reset in your local time, as in "resets 4pm (America/Los_Angeles)".

*A sign-in limit message names no setting.* Version 2.1.321 removed gateway setting names from these messages in Claude Code and on the `/device` page. The gateway's own log still names them, so the operator can look there. The same release made gateway error messages show the gateway's address without any user name or password.